**How to Work Through Missing Video and Audio in the Zoom Video SDK**

These steps follow the Video SDK troubleshooting reference in the Zoom plugin, a partner-built Claude plugin for Zoom integrations. Each symptom has one possible cause and one suggested fix in that reference.

**When video is the problem**

1. Look at what the user sees. If the screen is black, permission may have been denied, so request camera permission.
2. If video never starts, the camera may already be in use. Close the other apps that are using the camera.
3. If video appears but its quality is poor, bandwidth may be limited. Check the network connection.

**When audio is the problem**

4. Find out which direction has failed. A user who can't hear the other participants may be in a session where audio was never started. The fix is a call in the application:

```
startAudio()
```

5. A user whom the others can't hear has a different possible cause, microphone permission. Request mic permission.
6. If sound works but participants report an echo, speaker feedback may be responsible. Have the user put on headphones.

Steps 1 and 5 are both permission problems, one for the camera and one for the microphone. Steps 4 and 5 are easy to confuse because both get reported as "no audio", yet the reference treats them separately: not hearing others leads to `startAudio()`, while not being heard leads to a permission request. Asking the user which side is silent decides which fix to try first.